**Q: What command does the IB Deck Checker skill run to compare numbers, and what does the input look like?**

The `ib-check-deck` skill (IB Deck Checker), in the Pitch Agent plugin of Anthropic's anthropics/financial-services repository, checks number consistency by running an extraction script on the text Claude collected from the deck:

```bash
python scripts/extract_numbers.py /tmp/deck_content.md --check
```

The script expects markdown-like input with slide markers, where each marker is followed by that slide's text:

```
## Slide 1
[slide 1 text content]

## Slide 2
[slide 2 text content]
```

Claude writes the extracted deck text to the file in this format before running the command, so each piece of text stays under the slide it came from.